Manually approve is a permission mode in Claude in Chrome, called Ask before acting in the classic side panel. It matters because Claude does not always ask before clicking "send," "publish," "post," "submit," or similar action buttons: whether it asks depends on the request and on the permission mode. The actions involved include sending emails, posting to social media, submitting forms, and messaging others on the user's behalf. To review them first, a user should say so in the prompt and consider switching to Manually approve.